**Did BlueFlame AI actually test whether Claude gives consistent results, or just assume it?**

By its CTO's account, BlueFlame AI tested it. Consistency and reliability were paramount when the company chose Claude for its investment analysis platform. CTO Ed Chu explained why in Anthropic's case study: "Our clients expect deterministic outcomes—they can't afford randomness in their analysis." He then described what the company found: "Through our testing, Claude has proven to be consistently reliable." That finding is Chu's report of BlueFlame's own testing.